A logistics company runs a route-planning agent in Claude Managed Agents sessions. When one gets flagged, its lookup job reads the user field, finds a value beginning `sesn_`, and fails to match any dispatcher. A developer starts writing a regular expression to pull details from the message text.

That workaround is fragile. Under Enterprise Frontier Safeguards (beta) on Claude Platform, a Transcript is the JSON copy of a message in a Safety Case, Anthropic's request to investigate. For a message from a Claude Managed Agents session, it looks different:

- `request.metadata.user_id` holds the session's ID (`sesn_...`), not the company's own user ID.
- `request.model` is `claude-managed-agents`.
- `response` is `null`.
- `request.messages` holds placeholder text whose wording can change, so it should not be parsed.

The job can check `request.model` first and, on that value, treat `user_id` as a session ID.